# Which change is worth making first? Four measured options for a Claude Sonnet 5 agent

Anthropic measured several changes on one job in August 2026: triaging 20 issues with Claude Sonnet 5, three runs per configuration. Match your agent to a row.

| Your agent | Change | Measured effect per run |
| --- | --- | --- |
| Carries a large tool catalog | Mark added definitions `defer_loading` behind tool search | $1.02 to $0.56 at 502 tools (45% less) |
| Has an MCP server attached through the MCP connector that it barely needs | Defer the server's toolset | $0.70 to $0.56 (20% less) |
| Ends with a two-line LABEL/SUMMARY answer | Use one `DECISION \| LABEL \| REASON` line, reason under 15 words | 39% fewer output tokens, 13% lower cost |
| Ends with a long memo | Shorten it | The memo cost 2.8 times the one-line answer |

**Large catalog.** With caching on, tool search held cost at $0.55 to $0.56 from 7 through 502 tools, while loading everything started at $0.55 and climbed. The saving depends on catalog size. Every run got 15 to 18 issues right either way, and none called a catalog tool.

**MCP server.** The test used a public GitHub MCP server, and both arms scored 17, 16 and 16. Those requests had no tool search tool. Deferred runs never called the server's tools, while loaded runs called `issue_read` 3 or 4 times each. The result says little about an agent that must use those tools.

**Answer format.** These runs also had prompt caching on. The memo had six headed sections and the instruction "Be thorough and explicit." It consumed six times the output tokens of the two-line answer.